No edit overwrites an existing version of an agent in Claude Managed Agents (beta). Take a review assistant whose instructions are changed to ask for tests: the earlier configuration stays unmodified, and the changed configuration becomes another version of the same agent. In the Go SDK, both appear when the versions are listed with `client.Beta.Agents.Versions.ListAutoPaging`. The property behind this behavior is that the agent object, which holds the model, system prompt and tools, is immutable per version.